On a university lab workstation, a research assistant is writing both halves of a Model Context Protocol (MCP) setup: a client, and a server that reads experiment logs. She assumes she must start the server herself and then find some way for the client to reach it.

The stdio transport arranges this differently. A transport is the channel that carries MCP's JSON messages, and with stdio the client launches the MCP server as a subprocess. The two programs then communicate through standard input and output streams. She writes her client so that it starts the server and uses those streams.

One limit applies: the stdio transport only works when the client and the server run on the same machine. Her workstation setup qualifies, but a server on the lab's separate storage computer could not be reached from the workstation this way.